Two agent files side by side, `agents/lead.md` and `agents/reviewer.md`, are connected once the lead names the reviewer as a subagent, meaning an agent it delegates work to. In an `ant apply` project for the Claude API, the relative path `./reviewer.md` does the naming, provided the `ant` CLI is version 1.40.0 or later. It goes in the `predefined_agents` list, inside the `multiagent` block of the lead's frontmatter:

```yaml
multiagent:
  type: multiagent_20261001
  subagents:
    type: enabled
    predefined_agents: [./reviewer.md]
```